Why would code still use the beta Skills namespace of a Claude SDK once it stops sending `skills-2025-10-02` and returns the same shapes as `client.skills`? It is where beta names are accepted for Agent Skills features that are in beta. On those releases, such as Python 1.2.0 or Go 1.68.0 and later, the caller supplies the name of the beta to `client.beta.skills`. C# and Go take it through `Betas`, Java through `.addBeta()`, Rust through `.add_beta()`, and the remaining SDKs through `betas`.